**Pulling follow-ups from meeting notes with Claude**

After every meeting someone needs a record of who does what and by when, and an AI is good at pulling items out of messy notes. Claude can be told to extract each action along with its owner and due date, and to put "unassigned" wherever it would otherwise have to guess. A person who attended the meeting can spot anything left out. The Claude Academy course AI Fluency for Scientists (beta) lists this well-scoped example skill as "action list."